**New to this codebase. Any slash command example that walks me through a file?**

Look at `/explain`, one of the simple examples in the command-development skill of Anthropic's plugin-dev plugin for Claude Code. It is saved as `.claude/commands/explain.md` and starts with:

```markdown
---
description: Explain how code works
argument-hint: [file-or-function]
---

Explain @$1 in detail
```

`$1` is the first argument you pass, so both `/explain src/utils/cache.ts` and `/explain AuthService.login` are shown as valid uses. The rest of the file asks Claude for five parts: an overview, a step-by-step walkthrough, inputs and outputs, edge cases, and usage examples. Its closing instruction sets the audience: "Explain at level appropriate for junior engineer."